**Refusals and fallback under Resumable Messages**

Under Resumable Messages (beta, header `resumption-2026-10-08`), fallback is the mechanism by which a refused turn passes to a different model. It should not be confused with a fallback credit token, which comes from a request made without Resumable Messages. A request that has a fallback credit token and no resumption token gets a 400 error with the code `resumption_token_required`, and the fix is to send that retry without `resumption` as well.